**Q: How does `/legal-response` decide on tone?**

The `/legal-response` skill in Anthropic's Legal Productivity Plugin, which drafts replies to common legal inquiries from templates, tells Claude to adjust tone on four factors.

- **Audience:** internal vs. external, business vs. legal, and individual vs. regulatory authority.
- **Relationship:** a new counterparty, an existing partner or an adversarial party.
- **Sensitivity:** a routine inquiry, a contentious matter or a regulatory investigation.
- **Urgency:** a standard timeline vs. an expedited response.

These adjustments belong to the customization guidelines of Step 5, where Claude fills in the template. The baseline that step sets is a tone that is professional, clear and not overly legalistic for business audiences.